**Q: Third-party libs needed for Zoom Meeting SDK on Windows? Install commands?**

Two libraries are required, jsoncpp and curl, according to the Meeting SDK Windows reference in the partner-built Zoom plugin for Claude (Anthropic's knowledge-work-plugins repository). Both are installed through vcpkg, the C++ package manager. The suffix after the colon is the triplet, which names the target architecture and platform, so pick the pair that matches your build:

```powershell
# For x64
.\vcpkg install jsoncpp:x64-windows
.\vcpkg install curl:x64-windows

# For x86
.\vcpkg install jsoncpp:x86-windows
.\vcpkg install curl:x86-windows
```

Setting a default triplet is an optional extra step:

```powershell
$env:VCPKG_DEFAULT_TRIPLET = "x64-windows"
```